**Test checklist for a Zoom Cobrowse SDK integration**

This checklist follows the zoom-cobrowse-sdk skill in the partner-built Zoom plugin (GitHub repository anthropics/knowledge-work-plugins). A Cobrowse session has two roles: a customer who shares a web page and an agent who views it.

**Set up**

- Open two separate browsers. An incognito window alongside a normal window also works.
- Compare the agent page's iframe with the skill's example, which carries `allow="autoplay *; camera *; microphone *; display-capture *; geolocation *;"`.

**Connect**

- In the customer browser, open the customer page and click "Start Cobrowse Session".
- Note the 6-digit PIN that is displayed.
- In the agent browser, open the agent page and enter that PIN.
- Confirm that the session connects and that the agent sees the customer's page.

**Exercise the features**

The skill names three things to test once the two sides are connected: annotations, data masking and remote assist.

- *Annotations* are drawings on the shared screen. The available tools are a pen whose marks persist, a vanishing pen whose marks disappear after 4 seconds, a rectangle, a color picker, an eraser and undo/redo.
- *Data masking* hides chosen content from the agent. It works on text nodes, form inputs and select elements. Images and links are not supported for masking, so they should not be expected to be hidden.
- *Remote assist* lets the agent scroll the customer's page. Scrolling is the only supported type, written `remoteAssistTypes: ['scroll_page']`. In the `remoteAssist` setting, `enable: true` turns the feature on, `enableCustomerConsent: true` means the customer must approve, and `requireStopConfirmation` controls confirmation when stopping.